The capability-first workflow on Claude Platform addresses efficiency after three earlier steps: implementing with Claude Opus 5.6, optimizing prompts for that model, and evaluating whether performance meets the requirements. As the workflow is refined, two options are available to try. One is a lower level of effort, the parameter that trades intelligence for speed and cost. The other is a more efficient Claude model.